At a science center, a touchscreen kiosk answers visitors' questions through the Claude API. When the model declines a question, the kiosk code notices, builds a second request for a different model and sends it. The developer would like to stop maintaining that second path.

Claude Platform has a feature for this job: server-side fallback. The API itself retries a refused request on another model and returns one response. Because the retry takes place inside the same API call, the kiosk sends a single request.

The feature is in beta and needs the beta header `server-side-fallback-2026-07-01`. With the Python SDK, the kiosk calls `client.beta.messages.create(...)` on a supported model such as `claude-opus-5-6`, adding `fallbacks="default"` and `betas=["server-side-fallback-2026-07-01"]`. A refusal can still occur: when the stop reason is `refusal`, no model answered.